**`cost_usd`: viewer or manual calculation**

`cost_usd` has two possible origins in a `/claude-api hillclimb` run, the loop that tunes a Claude-powered app against an eval. If the full report viewer is on disk, it derives the figure for every `results.jsonl` row. Without it, you calculate the figure per row at reporting time, using current model prices. Cache writes count at 1.25× the input rate. Cache read pricing varies by model, so use the rate of the row's model.